**Q: As the engineer reviewing this setup, I want to know: how does the Linear API key get attached to Claude Tag's requests? Is it sitting in the sandbox?**

The key is added outside the sandbox. For the Claude Tag Linear connector, a component called the Agent Proxy injects the Linear credential at the network boundary. The credential in question is the Linear personal API key, starting with `lin_api_`, that an admin enters in the Claude's API key field when adding the connector, where the allowed website is preset to `api.linear.app`. What that key can write to is still set in Linear, by scoping it to specific teams when you create it.